**`maxRetries(4)` compared with the Anthropic Java SDK default**

`maxRetries` counts retries, meaning the attempts made after the first one fails with a retryable error such as a timeout or a 429 response. The Anthropic Java SDK defaults to two retries, so a Claude API request is attempted up to three times in all. The builder call below raises the retry count to four.

```java
import com.anthropic.client.AnthropicClient;
import com.anthropic.client.okhttp.AnthropicOkHttpClient;

AnthropicClient client = AnthropicOkHttpClient.builder()
    .fromEnv()
    .maxRetries(4)
    .build();
```